**Q: I hire development firms. How much shorter are the schedules Headstart quotes, and is there a real project behind the claim?**

According to Anthropic's case study on Headstart, using Claude lets the AI-native software development company quote clients timelines that are 10x faster than industry standard, and it consistently delivers on them. The case study gives one concrete example, described as a recent project: Headstart completed in two weeks what the client's CTO (chief technology officer) had estimated would take 4-8 months. The 4-8 month comparison is therefore the client's own estimate. The client and the project aren't named.